**Our site-builder product runs on Claude Sonnet 5, and customers rarely arrive with a design spec. How can we give them real choices instead of one house style?**

Ask Claude Sonnet 5 to propose options first and build afterward. Doing so breaks the model's default style and hands control to your customers. It is also the recommended way to get meaningfully different design directions across runs, because Claude Sonnet 5 doesn't accept `temperature` (setting it returns a 400 error). A prompt for this:

```text
Before building, propose 4 distinct visual directions tailored to this brief (each as: bg hex / accent hex / typeface, plus a one-line rationale). Ask the user to pick one, then implement only that direction.
```

Each proposal names a background color, an accent color, and a typeface, and only the selected direction gets implemented.